For a quick local test of a comic-book translation tool, a developer exports `ANTHROPIC_API_KEY` and finds the app ignores it. The Python code explains why:

```python
from anthropic import Anthropic, WorkloadIdentityCredentials, IdentityTokenFile

client = Anthropic(
    credentials=WorkloadIdentityCredentials(
        identity_token_provider=IdentityTokenFile(
            "/var/run/secrets/anthropic.com/token"
        ),
        federation_rule_id="fdrl_...",
        organization_id="00000000-0000-0000-0000-000000000000",
        service_account_id="svac_...",
        workspace_id="wrkspc_...",
    ),
)
```

The Anthropic SDK checks five tiers and takes the first that yields a credential:

1. Constructor arguments
2. `ANTHROPIC_API_KEY` / `ANTHROPIC_AUTH_TOKEN`
3. An explicit `ANTHROPIC_PROFILE`
4. The federation environment variables
5. The implicit active profile

Here the constructor passes Workload Identity Federation credentials, which exchange an identity provider's JWT for a short-lived Anthropic token. Being tier 1, they beat the exported key. Constructing the client as `Anthropic()` with no arguments would let the key win instead, ahead of any profile or federation variables.